Sub-agents are a key capability of Claude Cowork, Anthropic's product for cross-app knowledge work that runs in the Claude desktop app. With sub-agents, Cowork takes a large task, breaks it into pieces and runs those pieces in parallel. The Claude Cowork product guide gives the purpose of working this way as streamlining the work.